An insurance-claims intake bot forces a particular tool on some turns, limits Claude to one call at a time on others, and accepts damage photos partway through. The developer sees the conversation history being reprocessed at exactly these moments.

With prompt caching in the Claude API, three changes invalidate the messages cache:

- changing `tool_choice`
- changing `disable_parallel_tool_use`
- toggling whether images are present or absent

The cache is a prefix ordered `tools` → `system` → `messages`. Messages are the last level, so these changes leave the tools and system caches intact.

Holding `tool_choice` and `disable_parallel_tool_use` constant across turns removes two of the three causes. If the bot has to vary `tool_choice` mid-conversation, the developer should consider placing cache breakpoints, which are `"cache_control": {"type": "ephemeral"}` markers, before the variation point. One example is a marker on the last tool in the `tools` array.